**Briefing: Anthropic's code modernization offering for Claude Code**

**Subject.** Anthropic publishes a solution page on claude.com titled "Accelerate code modernization with Claude Code."

**Positioning.** Claude Code is billed there as "the agentic modernization tool for enterprise legacy systems." Anthropic states that the product helps leading enterprises modernize their legacy codebases. The stated contribution is assistance with scalable migration, and the stated condition is that the integrity of business logic is maintained along the way.

**Speed claim.** Anthropic ties the offering to time-to-value, the interval before a project starts to deliver benefits. It credits two things with shortening that interval. The first is a set of proven approaches to modernization, refactoring and mitigating technical debt, which is the burden that aging or hastily written code places on later work. The second is Anthropic's ecosystem partners, who help provide comprehensive solutions that accelerate time-to-value further.

**Listed uses.** Anthropic names five ways in which teams are using Claude Code to eliminate technical debt faster:

1. Legacy system analysis
2. Systematic transformation
3. Automated testing and validation
4. Security and compliance updates
5. Documentation generation

**Note on the fifth use.** Documentation generation addresses legacy code that was never documented. Anthropic says teams use Claude Code to create modern documentation from such code. The purpose it gives is to capture institutional knowledge, meaning an organization's accumulated understanding of how and why its systems work, before that knowledge is lost.